The compliance restriction ranks first among the organization restrictions on Bundle changes in the Claude Tag API (beta, Claude Enterprise organizations only). It covers organizations with a restricted compliance configuration, zero data retention for example. Because the first matching restriction determines the response, such an organization gets `403` `compliance_configuration_restricted` when it adds to a Bundle, even if it also uses a customer-managed encryption key (CMEK) or stores its data outside the US.